To send a teammate a Claude Code task that is already set up when it opens on their phone, share a link that prefills the Claude mobile app's new-session page. Such a link can carry a prompt, a repository, a branch, a permission mode, or a model. Build it from `https://claude.ai/code/new` by adding the matching parameters, which are `q` or its alias `prompt`, `repo`, `branch`, `mode`, and `model`. All five apply only in the iOS or Android app, since a browser opening the link drops `branch`, `mode`, and `model`.

```text
https://claude.ai/code/new?q=Find%20why%20the%20deploy%20failed
```